**`aria-hidden="true"` on the Claude button's logo**

`aria-hidden="true"` on the `<svg>` element hides the logo in a Claude button from screen readers. The words beside it already name the button, which is the reason the logo is hidden:

```html
<a class="claude-button" href="/auth/claude">
  <svg xmlns="http://www.w3.org/2000/svg" viewBox="0 0 24 24" width="20" height="20" aria-hidden="true">
    <!-- logo path, omitted here -->
  </svg>
  Sign in with Claude
</a>
```

A button built without HTML, as in a mobile or desktop app, should hide its logo as well. Claude Platform OAuth is in beta and can change.